**Q: We confirmed good standing for our entities about 18 months ago. The claude-for-legal entity audit will count those as fine, correct?**

A: No. The health audit (`--audit`) of the entity-compliance skill, part of the corporate-legal plugin in Anthropic's claude-for-legal repository, treats a `confirmed_good_standing` date older than 12 months as stale. An 18-month-old confirmation would be marked as worth refreshing, especially if M&A or financing is anticipated.

The audit also flags entities that have no `confirmed_good_standing` date at all. For those, it is unknown whether the entity is in good standing, and the skill calls that a risk if a transaction requires a good standing certificate on short notice. The output counts the two groups separately, as "No record" and "Stale (>12 months)".